**Claude apps gateway startup output on a fresh database**

Claude apps gateway, the self-hosted server for Claude Code, writes a fixed sequence to stderr when it starts on a fresh database: a `config.load` event, a migration-lock line, the applied migrations, a startup banner, and finally the listening line. If the lock wait persists, another replica may be migrating; check `pg_locks` for key 6775156. The banner is left out of this sample:

```text
{"ts":"2026-06-10T17:03:21.114Z","evt":"config.load","path":"/etc/claude/gateway.yaml","sha256":"…"}
[gateway] 2026-06-10T17:03:21.395Z info waiting for migration lock (another replica may be migrating; check pg_locks for key 6775156 if this persists)
[gateway] 2026-06-10T17:03:21.408Z info migration 1 applied
…
[gateway] 2026-06-10T17:03:21.431Z info migration 8 applied
[gateway] 2026-06-10T17:03:21.512Z info claude gateway listening on http://0.0.0.0:8080
```